A toy company's developer wants a monthly digest to say "risk accepted by" followed by a name, but the field for the person is `null` on every Claude Enterprise security control. Her key holds only `read:compliance_org_data`.

In the Compliance API's Security posture response, an attestation is a person's sign-off on a control, and `attested_by` identifies that person. It is filled only for a key with `read:org_audit`, or with both `read:compliance_org_data` and `read:compliance_user_data`.

Even then it holds no name, only a user ID starting with `user_`. That ID is the same as the `actor`'s `user_id` on the attestation activity, so the two records can be matched. List organization users turns the ID into a name and email address, but it covers current members, so the digest needs a fallback for people who have left.